Advice and its token counts reach a streaming client in two different events when the executor model uses the advisor tool, in beta on the Claude API. The guidance lands first and all at once, so there is nothing to accumulate, and executor text starts flowing again afterward. The counts come later, in the updated `usage.iterations` array of a `message_delta` event. A handler therefore reads usage from `message_delta` and takes the complete `advisor_tool_result` block from one `content_block_start` event.